**What actually unlocks mid-chat system messages in the Python SDK: a flag, a special endpoint, something else?**

Your choice of model does. Mid-conversation system messages, which are `{"role": "system", ...}` entries inside `messages`, need no beta header. In the Anthropic Python SDK you send them through the ordinary `client.messages.create`, and the `model` argument has to name a model that supports them. An unsupported model returns a 400 with `role 'system' is not supported on this model`.

```python
response = client.messages.create(
    model=MODEL_ID,  # a model that supports mid-conversation system messages
    max_tokens=16000,
    messages=[
        {"role": "user", "content": "How do I read a JSON file?"},
        {"role": "system", "content": "Keep responses under 40 words."},
    ],
)
```